When the season ends, a ski-rental chain's booking assistant no longer needs the winter price lists and trail maps that it gave Claude. The developer clears their identifiers from his own database and considers the cleanup finished, yet the documents still appear when he lists what Anthropic is storing.

Removing a local record does nothing to the stored copy. The Files API, which holds those uploads at `/v1/files`, is not eligible for zero data retention. It stops retaining a file in two ways: the developer deletes the file explicitly, or the file reaches its configured expiration.

For the off-season cleanup, he lists the files with `GET /v1/files`, picks out the winter ones, and runs the delete operation on each `file_id`. Listing and deleting are both free. File-related calls are limited to approximately 500 requests per minute, so a large purge should be paced.